Each time you sit down to work with Claude on a Blender scene, the connection has to be started from within Blender, even if everything was installed earlier. Only the installation is a one-time job, and it has two halves: one in Claude Desktop, and an add-on in Blender that lets the two applications talk to each other. The Claude Desktop half consists of adding the Blender connector.